**Q: Why does MagicSchool care so much about false alarms, and did it manage to cut them?**

Chris Rohlfs, Staff Data Scientist for AI Trust, Safety, and Quality at the K-12 AI platform MagicSchool, said that when a moderation tool raises too many flags for perfectly normal content, educators stop looking to it as a meaningful signal. In his words, "Being precise, both in terms of when there's an issue and why it's troubling, is key for safety." Rohlfs said MagicSchool's tool had consistently been effective at identifying real signals of self-harm and mental distress but used to give false alarms too. He credited the partnership with Anthropic and advances to MagicSchool's moderation system with a 3x reduction in incorrect flagging across key categories.